Replying to a Code Review comment is the way to explain your code or disagree with a finding that Claude posted on a GitHub pull request. Code Review is Claude's managed pull request review service. Your reply doesn't close the thread; it stays open. When the pull request is next reviewed, that review reads the replies on its earlier findings and can either resolve the thread or post one follow-up reply.